**If I zone out for ten minutes in a Zoom call, is there a way to find out what I missed while the meeting is still going?**

There is. Zoom AI Companion, Zoom's AI assistant, has a feature called In-Meeting Questions that lets you catch up on missed parts of a meeting by asking the assistant directly. Anthropic's case study on Zoom gives two example questions: "What were the key points just discussed?" and "Was my name mentioned?" The case study says the feature helps combat the fatigue and distraction often associated with back-to-back meetings. AI Companion is powered by Anthropic's Claude along with other third-party models.